**How high can timeouts go on the Claude Code self-hosted runner? I want a 30-day session limit.**

Thirty days is over the limit. Most duration flags on the runner have a maximum, chosen to keep each timeout inside the runtime's 32-bit timer ceiling of roughly 24.85 days:

* The `--*-min` flags, such as `--kill-session-after-min`, cap at 10080 minutes (7 days).
* `--drain-grace-sec` caps at 604800 seconds, also 7 days.
* `--drain-wait-sec` caps at 86400 seconds (24 hours).

Two flags have no cap: `--session-stop-grace-sec` and `--post-session-hook-timeout-sec`. A flag value over its cap makes startup fail with an error. The runner executes Claude Code cloud sessions on your hosts in a self-hosted environment, a feature in public beta on Team and Enterprise plans.